A freelance web developer keeps an older copy of Claude Code on her laptop. She wants an add-on that pauses dangerous delete commands, and she wonders whether her version can load it.

The add-on is Blast Radius, a mod in the anthropics/claude-code-playground repository. A mod is a Claude Code plugin with a hooks module that can change what Claude Code does and draw its own interface. Blast Radius requires Claude Code 2.1.287 or later, the versions in which mods load by default.

Its README mentions two older version numbers, and neither is the requirement. According to the README, the mod was built and tested on 2.1.280, and `claude plugin validate` passes on 2.1.285. Her copy needs to be 2.1.287 or newer, so if it is older she should update Claude Code before loading Blast Radius.